# Briefing: Effort and Quality Rules for the Initiating-Coverage Final Report

**Subject.** Task 5 (Report Assembly) of the `initiating-coverage` skill in the equity-research plugin of Anthropic's `financial-services` repository.

**The standard.** The skill aims for professional institutional research that is "Indistinguishable from JPMorgan/Goldman Sachs". Its reasoning is that institutional investors making million-dollar decisions will read the report. It describes the document as the final work product of a 6-10 hour equity research process and names five required qualities: complete, comprehensive, professional, thorough and dense.

**Effort expected.** Under the heading "SPARE NO TOKENS OR EFFORT", Claude is instructed to use the entire token budget if needed. Each section is to be written in full. All charts from Task 4, the earlier charting task, are to be embedded throughout the document, and every financial table is to be extracted from the Excel model with none skipped.

**Page density.** The report should be text-dense, with charts appearing every 200-300 words. Text and visuals together should cover 60-80% of every page.

**What is banned.** Four stand-in phrases are listed, each paired with a correction:

| Forbidden phrase | Instruction |
|---|---|
| "This section would include..." | Write the actual section |
| "Charts would be inserted here..." | Insert the actual charts |
| "See financial model for details..." | Extract and write the details |
| "For brevity, we'll summarize..." | No summarizing; write in full |

Three further shortcuts are ruled out: dropping sections to conserve tokens, producing abbreviated versions, and pointing to external files in place of including their content.